Compare the scopes that you plan to request with what the MCP server advertises before an Owner adds its connector on a Claude Enterprise MCP tunnel. Scopes named in the server's `401` response come first, and `scopes_supported` in `/.well-known/oauth-protected-resource` counts only when that response lists none. The resulting set is what Claude registers under dynamic client registration. A planned scope outside the set calls for your own OAuth client. The planned scopes go in **Requested scopes** under the **Tunnel OAuth configuration** setting.